**Q: Does Adspirer Social Ads include an agent for bigger jobs, or only skills and commands?**

It includes one agent, named `adspirer-social-advertising-agent`, which is meant for multi-step paid-social work. The agent coordinates four kinds of activity across Meta and TikTok: campaign analysis, creative research, planning, and approved paused builds. To do this it uses the Adspirer Social Ads skills that come in the same Claude plugin. The phrase "approved paused builds" matches how Adspirer's plugin treats campaigns generally, since new ones are created paused and every spend change needs the user's approval.